**Q: The REST API skill in the Zoom plugin has an `examples/` folder. I assume I can copy Marketplace endpoint paths straight from there and treat them as definitive?**

No. The Zoom plugin's Marketplace API reference, `marketplace-apps.md` in Anthropic's knowledge-work-plugins repository, gives the two places different jobs. The `examples/` folder is for orchestration patterns, and the reference says not to use it as the canonical source of path names. For endpoint discovery and inventory, use `marketplace-apps.md` itself, whose methods and paths are generated from the official Zoom API Hub `paths` object. Read an example to see how calls are orchestrated, then take the path name from the reference file.